A museum's collections assistant processes 3D scans of artifacts, which takes minutes, and also looks up catalog records through the MCP connector. A curator cancels a scan just after Claude's latest response asked for a catalog record that hasn't come back. The developer's cancel routine handles only the scan.

The scan is an async tool call on the Claude Messages API: it was answered with a `tool_result` whose `status` is `"running"`. Ending it early takes the ordinary steps: write a `failed` result, add it to `messages`, answer any `tool_use` block left without a result, and stop the work in application code.

This case needs more. When the last response has a server tool call or an MCP connector call with no result, Anthropic's separate async-tool rules for requests with server tools apply as well. The cancel routine should check the last response for such a call before building its message.